**Older model, more stable webhooks?**

*Here's my theory, tell me if it's silly. If I point my agent at something that's been around longer, say `claude-sonnet-4-6` instead of `claude-opus-5-6`, would the webhook feature be past beta for it?*

Changing the model won't change the status. Webhooks for Claude Managed Agents are in beta on every model, so an agent on `claude-sonnet-4-6` and an agent on `claude-opus-5-6` get the same beta feature. Both need the beta header `managed-agents-2026-04-01`.

The platform makes no difference either: Managed Agents is listed as beta for all models on the Claude API and on Claude Platform on AWS. Choose the model that suits the agent's work, and treat webhooks as beta whichever one you pick.